**One last message after the budget ran out?**

*My agent burned through the budget I set, and I only want to send "summarize what you did." I assumed the limit wouldn't block something that small. Claude Managed Agents session, async tools.*

It does block it. Once a Managed Agents (beta) session with async tools has reached its budget, the API rejects a `user.message` event with status 400. You have two ways to get the message accepted: raise the budget or remove it, and then send the event. If you raise it, remember that the budget's amount is in cents, so `"500"` means $5.